**The sample data dictionary (step 1 of a Claude tool's JSON schema)**

The sample data dictionary is the first thing written when creating a JSON schema for a tool function used with Claude on Amazon Bedrock. It is a Python dictionary of all the function's keyword arguments, each paired with sample data. For the function `process_data`, `"ids"` is a list containing 1, `"profile"` has `"active"` set to `True`, `"primary_id"` is `"abc"` and `"value"` is 20.

```python
def process_data(ids, profile, primary_id, value):
    pass

{
    "ids": [1],
    "profile": {"active": True},
    "primary_id": "abc",
    "value": 20,
}
```